**The `settings` input as the replacement for `claude_env`**

`settings` is a Claude Code Action v1.0 input whose value is JSON. It replaces the deprecated v0.x input `claude_env`: environment variables that were listed under `claude_env` now go in an `env` object within the settings JSON. The migration guide's v1.0 example sets `NODE_ENV` and `CI` this way:

```yaml
- uses: anthropics/claude-code-action@v1
  with:
    settings: |
      {
        "env": {
          "NODE_ENV": "test",
          "CI": "true"
        }
      }
```